**We marked a plugin as Required, so I assume its hooks keep firing even if we turn plugins off across the org?**

That assumption is wrong. **Required** is one of the availability settings an Owner gives a plugin in a Claude Team or Enterprise organization, alongside hidden, available to install and installed for everyone. It doesn't override the organization-wide switch for plugins and skills under **Policy** in **Organization settings**.

Once that switch is off and a plugin stops loading, the plugin's hooks stop running too, even when the plugin is set to **Required**. Claude Desktop may also remove the synced copies it saved on members' computers, required plugins included. Those copies download again when you turn the switch back on, but changes members made to them don't come back.